Three to five named presets come with each interactive explorer, along with sensible defaults and a dark theme. When a user changes one of the controls, the live preview reflects the adjustment instantly. These features ship in every playground, the self-contained HTML file generated by the Claude marketplace plugin called Playground.